# Heartbeats and leases in self-hosted sandbox environments

When Managed Agents sessions run with a self-hosted sandbox environment, a worker holds a lease on a work item and keeps that lease alive by sending heartbeats. The Claude API operation for this is Record Heartbeat, a beta endpoint whose examples carry the header `anthropic-beta: managed-agents-2026-04-01`:

```
POST /v1/environments/{environment_id}/work/{work_id}/heartbeat
```

Two path parameters locate the target, and both are strings: `environment_id` names the environment and `work_id` names the work item. Each call records one heartbeat for that item in order to maintain the lease.

Developers do not need to write this call themselves. The SDKs and the CLI ship a pre-built environment worker that orchestrates sessions with self-hosted sandbox environments, and that worker calls Record Heartbeat and the other environment work endpoints automatically. The endpoints are documented as a reference only.

A successful call returns a `BetaSelfHostedWorkHeartbeatResponse` object with five fields:

| Field | Type | Meaning |
|---|---|---|
| `type` | `"work_heartbeat"` | The type of response |
| `last_heartbeat` | string | When the most recent heartbeat for the work item was recorded |
| `lease_extended` | boolean | Whether this heartbeat succeeded in extending the lease |
| `state` | string | The work item's current state |
| `ttl_seconds` | number | The effective TTL (time to live) applied to the lease |

Two of these fields deserve a closer reading. The value of `last_heartbeat` is an RFC 3339 timestamp, but it is an empty string when no heartbeat has been recorded for the work item, so code that parses it as a date has to allow for the empty case. The value of `state` always comes from a set of five: `"queued"`, `"starting"`, `"active"`, `"stopping"` and `"stopped"`.